The funding-digest skill, which turns S&P Global Capital IQ data into a one-slide deal flow PowerPoint as part of the partner-built S&P Global plugin in anthropics/financial-services, lists example prompts for users. Among them are "Give me a weekly deal flow digest for AI and fintech", "Summarize this week's funding in biotech", "What happened in venture this week across all sectors I follow?" and "Quick deal flow slide for climate tech this month".